A nightly job at a résumé-review service runs just after midnight UTC, saves the previous day's Claude cost, and never touches that row again. Days later, a fresh query shows a different figure for the same date.

The job reads `/v1/organizations/cost_report`, the cost endpoint of the legacy Usage and Cost API. Its data is daily: each UTC day appears only after that day ends, and the most recent day can be incomplete. A value captured moments after midnight is therefore provisional. The job can fetch the last few days on each run and overwrite what it stored, which lets an early figure be corrected. Asking for the day in progress won't help, because that day isn't returned yet.

The endpoint requires Admin API credentials and supports Claude Console organizations. For new integrations, use the Usage and Cost Analytics API, which is in beta.